**Using a client secret with Claude Platform OAuth. What value does `client_assertion_type` take then?**

None: you drop it. A confidential client that authenticates with a secret sends `client_secret` in place of both `client_assertion_type` and `client_assertion`:

```json
{
  "client_id": "YOUR_CLIENT_ID",
  "client_secret": "YOUR_CLIENT_SECRET"
}
```

Credentials belong in the request body only. `auth.claude.com` rejects credentials placed in a URL query string. It also doesn't read credentials from an HTTP Basic `Authorization` header, and the pushed authorization request (PAR) endpoint can refuse a request that carries one, so leave that header off entirely. Claude Platform OAuth is a beta, and this behavior can change.